**Setting up Claude Code in the Claude desktop app**

Setup for Claude Code in the Claude desktop app, which needs a Pro, Max, Ultra, Team, or Enterprise subscription, goes in this order:

1. Install the app.
2. Launch Claude from the Applications folder (macOS), the Start menu (Windows), or the application launcher (Linux, where the app is in beta).
3. Sign in with your Anthropic account.
4. Click the **Code** tab at the top of the sidebar.

When the tabs appear as icons only, hover over one to reveal its name.